**I've always assumed thinking is opt-in on Claude's Messages API. Do I need to enable it, and can I shut it off?**

That assumption is mostly backwards. Thinking, where Claude reasons through a problem before answering, is on by default in the Messages API. To switch it off, send this value for the `thinking` parameter:

```json
{"thinking": {"type": "disabled"}}
```

There is a condition: `disabled` works only on models that accept that value, so it isn't a universal off switch.

The opt-in case does still exist. Where thinking is off by default, you turn it on by setting the `thinking` parameter in the request, for example to `{"type": "adaptive"}`.